The `usage` object is part of the response from the Claude API's Create a Message endpoint, and it reports token counts. Among them are cache token counts and thinking token counts. The endpoint's reference at `https://platform.claude.com/docs/en/api/messages/create.md` defines this object alongside the other response fields, the stop reasons and the streaming event types.